# Working in the Claude Code terminal after version 2.1.334

Claude Code 2.1.334, released on December 1, 2026, changed four things in everyday sessions. Running `claude --version` shows whether that release or a later one is installed.

The first concerned the `/model` list. The release gave it a search box, which appears only when the list holds more than 25 models. Typed text is matched against model names and against model IDs, so either works as a query. To use `s` or the number keys while the box is showing, press ↓ first.

The second concerned auto-compact, Claude Code's automatic compaction of a conversation. Its auto setting is chosen per model, and 2.1.334 moved that setting to near 400K on most current 1M models. Headless `-p` runs and SDK runs were included. At release the change was still rolling out, though it was already on for anyone using a third-party provider or running with telemetry off. The size that `/autocompact` sets also gained a place in `/config`, in a row named Auto-compact window, where it can be read and changed.

The third was a change to the Grep tool. In some sessions it began to apply fewer ignore files, with the result that a search can show files those ignore files had been hiding. A longer result list after upgrading can come from this change alone.

The fourth was platform support: `/desktop` and its command-line counterpart arrived on Windows computers with Arm processors.

```
claude --desktop
```